**Q: I'm new to the Clinical Trial Forecast skill. When the integrator agent updates its notes, how long is the result, and what is supposed to be in it?**

The integrator prompt in Anthropic's anthropics/life-sciences repository tells the agent to rewrite the whole file `knowledge/{{section}}.md`, where `{{section}}` is a placeholder for the report section being maintained. The rewrite must be a "complete, self-contained, well-cited synthesis", and its length limit is written as `<= 1500 words + tables`, meaning at most 1500 words with tables on top of that.

Four things have to be covered: what is now believed, the numbers that support it, where sources disagree, and what remains open. Disagreements and gaps are therefore part of the required content alongside the current conclusions.